**Q: Our sessions use AWS and Google Cloud keys through the self-hosted Agent Proxy. Is there a setting that stops copies in S3 or Cloud Storage?**

There is one, with a limit. Turning on the proxy's `storage` type of block adds a block on S3 and Cloud Storage copies made with an AWS or Google Cloud key. It's best-effort, so it isn't a guarantee that every copy is stopped.

Use it alongside a narrow `allowed_hosts` list, the field in each secrets file entry that decides where a secret may go. Storage hosts can be shared with other customers: anyone can own a bucket on `storage.googleapis.com`, and a wildcard over all of AWS covers other customers' S3 website hosts.